**"User can't make selection" in AskUserQuestion troubleshooting**

"User can't make selection" is a troubleshooting entry in the command-development skill of Anthropic's plugin-dev plugin. It applies to prompts made with AskUserQuestion, the tool through which a Claude Code slash command offers the user choices. The entry gives four checks: option labels should be clear, descriptions should be helpful, the number of options should be considered in case there are too many, and the `multiSelect` setting should be correct. Setting `multiSelect: true` allows the user to select multiple options.